An operations engineer notices in her logs that her agent has begun spawning helpers that carry a copy of the whole conversation, although she never set that up. She wants only her own narrowly briefed helpers to run, and her first idea is to remove delegation altogether.

A narrower fix exists in the Claude Agent SDK. The helpers she saw are forks: subagents that copy the conversation so far instead of starting fresh. From Claude Code v2.1.302, Claude can start them with nothing configured. Adding an `Agent(fork)` deny rule stops this. The rule denies only the fork subagent type, and other subagents still run.

In Python:

```python
options = ClaudeAgentOptions(
    disallowed_tools=["Agent(fork)"],
)
```

In TypeScript:

```typescript
const options = {
  disallowedTools: ["Agent(fork)"]
};
```